The engineer behind a restaurant group's menu-costing tool has been handed a ticket to roll out Anthropic's enterprise safeguards, and she is unsure whether her own Claude Console login can do the job or whether she needs someone else.

Setting up Enterprise Frontier Safeguards (EFS), a beta offering on Claude Platform, has one stated prerequisite: the Organization Admin role in the Claude Console. If she lacks that role, she needs it or a colleague who holds it. The Organization Admin accepts the terms on the organization's behalf, and that acceptance also enables an Organization Admin to turn off Anthropic Human Review. This matters later, because a workspace with EFS always has Anthropic Human Review off, and the restaurant group's own people become responsible for reviewing any Safety Cases that Anthropic sends.